Members notice the moment Claude can access their data directly, which makes connectors the most visible change an admin turns on in Claude Enterprise. Admins can meet that visibility by telling members about every connector when it becomes available and explaining that switching it on remains each person's own choice. Members may also ask for further connectors, and those requests belong with the organization's named access owner.